**Q: My Zoom App's sidebar needs to tell the camera overlay which name to display. I figure I have to call `connect()` before the two can talk?**

No `connect()` call is required. According to the camera mode guide in the Zoom plugin of Anthropic's knowledge-work-plugins repository, the sidebar instance of a Zoom App sends a command with `zoomSdk.postMessage`, and the camera mode instance, which overlays content on the user's camera feed, receives it through an `onMessage` listener. The guide's example matches your case, passing a name for a name tag:

```javascript
// Sidebar instance
zoomSdk.postMessage({ command: 'show-nametag', name: 'John' });

// Camera mode instance
zoomSdk.addEventListener('onMessage', (event) => {
  if (event.command === 'show-nametag') {
    document.getElementById('name').textContent = event.name;
  }
});
```

The guide's quick start includes `postMessage` and `onMessage` among its `zoomSdk.config()` capabilities.